**Q: I have a few thousand eval rows. What can a script check automatically before anyone reads them?**

Tier 1 of the task audit in the eval-audit-and-sweep skill (Anthropic's anthropics/cwc-workshops repository) suggests a short script that loads every task and reports:

- the exact- and near-duplicate rate
- label or category balance
- prompt-length and expected-answer-length distributions, when applicable
- schema validity and missing-field counts
- any obviously malformed rows

Storage formats vary from one eval to another, so the skill has Claude inspect two or three rows first and code the script to whatever schema it finds. The audit guide describes these checks as cheap and exhaustive, and says they catch skew, duplicates, truncation and broken rows regardless of how large the set is.